**Same URL, different verb: adding versus listing skills**

Switching between adding something and seeing what exists takes only a change of HTTP method in the Claude Skills API. For skills, a `POST` to `/v1/skills` adds one and a `GET` on that same path returns the list; the operations are named CreateSkill and ListSkills. One level down, `/v1/skills/{skill_id}/versions` behaves identically for a single skill's versions, with CreateVersion behind `POST` and ListVersions behind `GET`. These calls work without an `anthropic-beta` header.